**Design note: a header allowlist for a test proxy in front of the Claude API**

*Context.* Our evaluation scripts use the OpenAI SDK and reach models through a small proxy that forwards only headers it knows. We are adding Claude through the OpenAI SDK compatibility layer, which serves OpenAI-style requests on the Claude API. An allowlist copied from the OpenAI route would strip values that the scripts need.

*Outbound.* Forward `authorization`, which the layer fully supports. Forward `anthropic-workspace-id` as well, because a personal or service account key scoped to the organization requires it on every request.

*Inbound.* The Python constant below is the new list.

```python
FORWARDED_RESPONSE_HEADERS = {
    "x-ratelimit-requests",
    "x-ratelimit-tokens",
    "x-ratelimit-remaining-requests",
    "x-ratelimit-remaining-tokens",
    "x-ratelimit-reset-requests",
    "x-ratelimit-reset-tokens",
    "retry-after",
    "x-request-id",
}
```

*Rationale.* The first two entries are new. Claude's responses omit `x-ratelimit-limit-requests` and put the request limit in `x-ratelimit-requests`. They likewise omit `x-ratelimit-limit-tokens`, with `x-ratelimit-tokens` holding the token limit. Without these additions, scripts behind the proxy would see how much allowance remains but not the ceiling.

The two `remaining` headers, the two `reset` headers and `retry-after` are carried over unchanged, as each is fully supported under its OpenAI name. The numbers reflect Anthropic's standard limits for the `/v1/messages` endpoint.

For tracing we list `x-request-id` and leave out `request-id`. In this layer, `x-request-id` is the header that carries the Claude API request ID.

*Scope.* The proxy serves model comparison only. For the full Claude API feature set, such as prompt caching and citations, we would use the native Claude API.